To let Claude Tag pull Sentry errors into threads, start in Organization settings, open Claude Tag, and go to the Claude's connectors tab. Clicking Add lets you select Sentry, which brings up a connect form with the fields "Claude's auth token" and "Allowed websites". Clicking Connect saves the Sentry connector. If this is the first Sentry credential added there, it turns on in all workspaces and channels at that moment.